**Q: A sample Python worker cancels its own task on `SIGTERM` and then swallows the `CancelledError`. That looks like a bug to me. Why do it?**

It's deliberate. In a Claude Managed Agents self-hosted sandbox (beta), canceling the `handle_item()` task when the container is stopped gives the `EnvironmentWorker` the chance to upload memory files that changed and remove the memory store directories before exiting. With the Python SDK, where `worker` is your `EnvironmentWorker`:

```python
task = asyncio.create_task(worker.handle_item())
loop = asyncio.get_running_loop()
for signum in (signal.SIGINT, signal.SIGTERM):
    loop.add_signal_handler(signum, task.cancel)
with contextlib.suppress(asyncio.CancelledError):
    await task
```

Both `SIGINT` and `SIGTERM` trigger `task.cancel`. The cancellation is expected, so `contextlib.suppress` absorbs it while you await the task. Import `asyncio`, `contextlib`, and `signal`.